Strong typing worries the maintainer of a C# plugin for a 3D printing slicer. She likes classes such as `MessageCreateParams`, yet she fears being boxed in if the Claude API has something her installed library doesn't model, and she is considering a hand-written HTTP client as a fallback. The Anthropic C# SDK, installed as the `Anthropic` NuGet package, addresses both cases. Its types exist to make the documented API convenient to use. Beyond that, it supports working with parts of the API that are undocumented or that the SDK does not support yet. Choosing the typed client for her plugin therefore doesn't limit her to what the types describe.